**Does the Claude TypeScript client work with OpenTelemetry?**

*We trace our services with OpenTelemetry. I was about to wrap every `client.messages.create()` call in a manual span. Is that the only way?*

You don't need a wrapper to get request spans. The Anthropic TypeScript SDK (`@anthropic-ai/sdk`) emits a span, OpenTelemetry's record of a traced operation, for each request that it sends. The condition is that your application registers an OpenTelemetry tracer provider, which is the component that supplies tracing to the application.

Once a provider is registered, your `client.messages.create()` requests produce spans, and you can send those spans to your observability platform. Anthropic's guide "Set up OpenTelemetry with the Anthropic SDK" covers how to send them there.